**Troubleshooting with Claude**

Troubleshooting with an AI such as Claude is best begun by stating the problem and asking for help solving it. When a table instruction from one chat fails to apply in another, a user can write:

```
In a different chat, I asked you to answer all my questions in the form of a table, but you did not do that here. What would I have to do for you to answer all my questions as tables in the future? Give me a step-by-step guide.
```